Manual, time-consuming and expensive, especially at global scale: that is how Lyft's Chief Marketing Officer, Brian Irving, characterized brand work, pointing to companies "From Airbnb and Eventbrite to Apple and Google." He said his priority as a CMO is growing the brand so the business grows as efficiently as possible. The first tool he had seen that actually understands brand and culture, and that powers better, faster work for marketers and partners, was brand.ai, the Claude-powered platform profiled by Anthropic.